# Design note: conversation history with Claude Haiku 5.5

An application that keeps multi-turn conversations on the Messages API often sends thinking blocks, the content blocks that carry the model's reasoning, back in later requests. Claude Haiku 5.5 places requirements on how that history is stored, replayed and routed, and they apply whichever earlier Haiku model the code is moving from.

**Record the account.** A stored conversation should be replayed through the account that produced it and its thinking blocks. A system that saves conversations under one account and replays them under another has to route each one back to its original account.

**Append, and leave earlier content alone.** When thinking blocks are sent back, the conversation has to stay append-only. Code that alters `system`, `tools`, or earlier entries in `messages` between requests of one conversation needs to stop doing so and add new turns at the end instead.

**Send everything across a model switch.** A router or fallback that moves a conversation from one model to another should keep sending the whole history. Some of these switches drop the conversation's reasoning.

**End on a user turn.** Assistant prefill, meaning a final assistant turn that the model is expected to continue, must be replaced for Claude Haiku 5.5. The last entry in `messages` should be a user turn.

**Own the refusal path.** Safety classifiers on Claude Haiku 5.5 can decline a request, which the client sees as `stop_reason: "refusal"`. No server-side fallback exists for this model, so the conversation loop has to check for that value and decide what happens next.